Tomás, an enterprise account executive, has a call this afternoon and no time to run one lookup after another and stitch the results together. What he wants is the finished preparation.

The ZoomInfo plugin for Claude includes pre-built skills, which chain ZoomInfo's tools into finished go-to-market jobs. Preparing for a meeting is one of them. Among the others are researching an account, mapping the buying committee, sizing the TAM (total addressable market), scoring accounts and leads, and analyzing a competitor or tech stack. The plugin's marketplace listing says there are many more.

Because Claude picks the skill that fits best, Tomás only has to state the result he is after. One sample prompt from the listing matches his day closely: "Prep me for my call with Datadog's VP of Marketing this afternoon." A ZoomInfo account is required.